# Questions and answers about Get Chat Project Usage

**Which endpoint shows how much each chat project is used?**
Get Chat Project Usage, a beta analytics endpoint of the Claude API, at `GET /v1/organizations/analytics/apps/chat/projects`. It reports activity metrics for every project in the organization for a given day, sorts them by project ID, and pages through them with a cursor.

**Who can call it?**
Organizations on a Claude Enterprise plan, using an API key that has the `read:analytics` scope.

**How fresh are the numbers?**
They are typically a day behind, though the lag differs from query to query. Asking for a day that is too recent produces an error that names the latest day available.

**Why did a figure change after it was first fetched?**
Data may be revised by a few percent over the days that follow, so a report that stores recent days should fetch them again later.

**Can it show which members use a project?**
Yes. `group_by[]=user_id` breaks projects out per member, and `group_by[]=rbac_group_id` breaks them out per RBAC group. The rows gain the requested dimension values as extra fields and continue to paginate through `next_page`. An unsupported dimension returns 400, and `group_by[]` allows up to 100 entries.

**Does it say who created a project?**
Usually. `created_by` is a user object containing `type: "user"`, a tagged `id` such as `user_...`, and `email_address`, and `created_at` gives the creation time in RFC 3339 format.

**When are those creation fields empty?**
If the project was deleted before attribution was recorded, both are null. If the creator's account no longer exists, `created_by` is null for that reason as well.